Workspaces, service accounts, federation settings and external keys belong to a Claude Platform organization, and Terraform manages them with an organization-level credential. The beta `anthropics/anthropic` provider offers these types for them, among others listed on the Terraform Registry:

- Workspaces and their members: `anthropic_workspace`, `anthropic_workspace_member`
- Service accounts: `anthropic_service_account`, `anthropic_workspace_service_account`
- Federation: `anthropic_federation_issuer`, `anthropic_federation_rule`, `anthropic_federation_rule_workspace`
- External keys: `anthropic_external_key`